**Q: Which SDKs get to skip the field ordering? Context: prompt caching plus Resumable Messages, Google-managed Claude.**

Four of them: Python, Go, Java, and PHP. On Claude Models on Google Cloud (Google managed), the general instruction for prompt caching with Resumable Messages (beta) is to write `messages` before `resumption` and before any other top-level field that changes mid-turn. In those four SDKs you do something else: pick a `max_tokens` value for the first request and send that same value on every request that resumes the turn. This is stricter than the usual rule, under which a resuming request may change `max_tokens`. If you send requests any other way, arrange the fields of every request body.